# How to build a look-and-click desktop driver with no keyboard (TypeScript)

Some desktop jobs need only a view of the screen and a mouse button. This recipe uses the beta computer toolset in the Claude TypeScript SDK and implements three tools. Tools you leave out are sent to the API as disabled. `Display` stands for your own wrapper around the desktop, and the code assumes that screenshots match the display's size.

```typescript
import {
  BetaAbstractComputerToolset20260801,
  type BetaComputerCursorPositionResult,
  type BetaComputerToolsetOptions,
  type BetaScreenshotResult,
  type BetaToolsetCallContext
} from "@anthropic-ai/sdk/helpers/beta/toolsets";
import type {
  BetaComputerCursorPositionInput,
  BetaComputerLeftClickInput,
  BetaComputerScreenshotInput
} from "@anthropic-ai/sdk/resources/beta";

class PointerDesktop extends BetaAbstractComputerToolset20260801 {
  constructor(private display: Display, options: BetaComputerToolsetOptions = {}) {
    super(options);
  }

  protected override async screenshot(
    ctx: BetaToolsetCallContext,
    input: BetaComputerScreenshotInput
  ): Promise<BetaScreenshotResult> {
    return { data: await this.display.pngBase64(), mediaType: "image/png" };
  }

  protected override async cursor_position(
    ctx: BetaToolsetCallContext,
    input: BetaComputerCursorPositionInput
  ): Promise<BetaComputerCursorPositionResult> {
    const { x, y } = await this.display.cursor();
    return { x, y };
  }

  protected override async left_click(
    ctx: BetaToolsetCallContext,
    input: BetaComputerLeftClickInput
  ): Promise<void> {
    await this.display.click(input.coordinate, input.text);
  }
}
```

1. **Split the imports.** The base class, options, call context and result types live in the toolsets helper module, as does `ToolError`. Input types live in the resources module. A Python version would take its input types from `anthropic.types.beta`.
2. **Keep the empty inputs.** `screenshot` and `cursor_position` have no fields to read, and neither do `left_mouse_down` and `left_mouse_up`, yet all four have an input type.
3. **Return the right shapes.** The screenshot is base64 data with a `mediaType`, and the cursor is `{ x, y }`. The click returns nothing, and Claude reads "Clicked."
4. **Handle a missing point.** When `input.coordinate` is null or undefined, click at the cursor. When `input.text` holds a modifier such as `"shift"`, hold it down during the click.

With no `confirm` callback, the SDK runs every call, including every click.